Covered Models, a group that includes Claude Opus 5.6, require 30-day data retention on Claude Platform on AWS unless the organization qualifies to use them under Zero Data Retention (ZDR). A ZDR arrangement therefore might not apply to every model. The Anthropic account representative can say whether an organization qualifies. One option for an organization that doesn't qualify is to keep workloads that need ZDR on a model without this requirement.